**Who selects the tool when a call is mandatory?**

When a Messages API request to Claude Opus 5 must end in a tool call, one decision remains: whether Claude or the developer chooses the tool. Given `get_order_info`, `send_email` and `create_invoice`, letting Claude pick among all three is `tool_choice` `{"type": "any"}`. Permitting only the email tool is `{"type": "tool", "name": "send_email"}`. Neither setting works on Claude Opus 5.6 or 5.5, Claude Sonnet 5.6 or 5.5, Claude Fable 5.2 or 5.1, or Claude Mythos 5.2 or 5.1, which respond with a 400 error. On models that do accept forcing, adaptive thinking is compatible, but manual extended thinking causes an error.